Answering **No** to a question about end users, while creating a Claude Platform workspace with Enterprise Frontier Safeguards (EFS) in the Claude Console, leads to a choice of user profile. You either select one that covers your whole application or have setup create it, which passes your answer to Anthropic. Whether **No** is the right reply is determined by the test that separates promptable offerings from non-promptable offerings.